**MCP servers: multiple conversations and connection reuse**

An MCP server built to Model Context Protocol specification 2026-07-28 is subject to two recommendations that follow from the protocol being stateless. First, it SHOULD be prepared to handle requests associated with multiple tasks, threads or conversations. Second, it SHOULD NOT require a client to reuse the same connection or process in order to perform related operations. Both are SHOULD-level rules, and both keep a server's behavior independent of which connection or process delivered a given request.